**Laying out the supporting pieces of a code-review bot**

A developer's pull-request bot on Claude Managed Agents uses a skill, a memory store and a vault. She wants all three defined in git and is about to paste an access token into one of the files.

The `ant apply` command of Anthropic's `ant` CLI (2.18.0 or later) syncs these resources from the repository, each in its own shape:

```
skills/pr-summary/SKILL.md
memory_stores/notes.yaml
vaults/team.yaml
```

A skill is a directory with `SKILL.md` at its root, so `skills/pr-summary/` is the resource. A memory store is a YAML file such as `memory_stores/notes.yaml`. A vault file holds only `display_name`, plus metadata:

```yaml
# vaults/team.yaml
display_name: Team vault
```

That file defines the vault as a container and never holds a credential, so her token stays out of it. Credentials have their own command, `ant beta:vaults:credentials create`.